Suppose a company's employees use Claude internally in one workspace while its customers' requests run in a neighboring workspace of the same organization. That arrangement falls short for a company offering Enterprise Frontier Safeguards (EFS) to customers on Claude Platform. It needs two organizations: one for the traffic that its customers generate and another for its own use of Claude, which is its internal organization.